A plugin from a `"required"` marketplace can lose its hooks in Claude Desktop on 3P while hooks under the managed settings' `hooks` key go on running. That pattern comes from the setting that turns off users' own hooks, which also covers every plugin that Claude Desktop delivers. A plugin keeps its hooks (actions run at set points in a session) when the same Claude Code managed settings install it and turn it on. The setting responsible is `allowManagedHooksOnly`, set to `true` in Claude Code managed settings.